**Finding the names and values for a parameter permission rule**

Writing a Claude Code rule such as `Agent(model:opus)` or `mcp__<server>__<tool>(param:value)` takes the tool's name, its parameter names and the values Claude really sends. You can read all three from an actual call. Prompt Claude so that it uses the tool, then look for the `tool_use` block with that tool in its `name` field and read the `input` field. The way to get this output is `claude -p` with the `stream-json` format; this example triggers the `Agent` tool:

```bash
claude -p "Use a subagent on Opus to list the test files" --output-format stream-json --verbose
```